**Why an untouched domain can need proof after editing a live app**

A developer who edits one redirect URI on a live Linked billing app may be asked to prove a domain that they didn't touch. Changing the homepage or a redirect URI makes the Claude Console check every domain the app uses and list those lacking coverage under **Prove your domain**. Other edits, such as a new name, bring no such request. Proving each domain also lets redirect URIs live away from the homepage's domain. This applies in the Claude Platform OAuth beta to organizations without invoiced billing.